**Version checklist for `AgentOutput` fields**

`AgentOutput` is the result type of the `Agent` subagent tool in the TypeScript Agent SDK. Several of its fields depend on the version in use. The SDK version tracks the Claude Code version it bundles, so a feature that requires a Claude Code version needs the SDK release with the same patch number or later.

| Field or behavior | Minimum version |
|---|---|
| `resolvedModel` on `"completed"` results | Claude Code v2.1.174 |
| `modelsUsed` | Claude Code v2.1.212 |
| Backgrounding meaning of `resolvedModel` | Claude Code v2.1.212 |
| `usage.fallback_credit` | TypeScript SDK v0.3.285, bundling Claude Code v2.1.285 |

On a finished task, `resolvedModel` is the model the subagent started on. It need not equal the requested `model` input, because `availableModels` or another override can apply. On an `"async_launched"` result, which marks a background task, it names whichever model was active when the task moved to the background.

A missing `modelsUsed` does not always point to an old version. The list exists only after a mid-run swap. It keeps the order of use and repeats a model that the run returned to. For `"async_launched"` it stops at the moment of backgrounding.

Version v2.1.207 changed the published type. Earlier, it had no `worktreePath`, `worktreeBranch`, `citations` or `toolStats.frameCount`, and its usage object left out `inference_geo`, `speed` and `iterations`. The `service_tier` field was limited to `"standard" | "priority" | "batch"`, whereas the current type is `string | null`. Code that reads results recorded by earlier versions should expect any optional field to be absent.